**Does the frontier model beat Sonnet on research tasks?**

Short version: Claude Fable 5.2 or Claude Sonnet 5.5, both at `high` effort?

Anthropic could not measure a quality difference between them on DeepResearch Bench II, a set of research tasks graded with expert-derived rubrics. Claude Fable 5.2, run before its release, came in 0.5 points ahead (57.7% against 57.2%), and the 95% interval of -1.2 to 2.2 contains zero. Price is where they diverged. A task averaged $4.86 on Claude Fable 5.2 and $1.13 on Claude Sonnet 5.5, a factor of 4.3. On this workload, then, the additional spend produced no detectable gain. The comparison used the Messages API with adaptive thinking and covers the 44 tasks that all settings answered and the judge graded in full.